**When only a new link restores refreshes**

An expired refresh token, one that has been used already, an ended connection and an archived workspace have the same remedy for a Linked billing customer: go through linking again. In the Claude Platform OAuth beta, `auth.claude.com` reports all of them as `invalid_grant`, so stop sending the token. That error also appears when the customer's organization is suspended, where the token is kept and the link left alone, so check for suspension and for a fault on your own side before you relink.